**Q: ToolUniverse for Claude looks like it's only for academic labs and pharma. Does it have anything for a regulatory agency?**

Government and regulatory agencies are among its intended users too. For them, the ToolUniverse integration aims at enhanced regulatory decision-making, improved analysis of adverse events, accelerated drug approval processes and comprehensive safety monitoring. Its resources include FDA databases covering drug approvals, prescribing information, adverse events, indications, contraindications and interactions, along with ClinicalTrials.gov. The integration is available as a desktop extension in the Claude Desktop App. These databases are third-party resources, and ToolUniverse states that it bears no responsibility for their accuracy, completeness or continued availability.